For translating a passage or a whole document without leaving a Claude conversation, the Claude marketplace offers a plugin covering 100+ languages. Its listing claims that it brings high-accuracy translation into Claude, and it handles entire documents as well as text. That plugin is DeepL, and its page is at claude.com/marketplace/plugins/deepl.